Marcus runs integrations for an agency whose staff use Claude in a Slack Connect channel with a client. He searched the admin console for the identifier to put in his gateway's allow list and found none.

The Claude Tag console doesn't display a subject (the `sub` claim of Claude's identity token under Federated agent access) in cases such as a Slack Connect channel, a group DM, or a direct message from a member without a Claude account. An older thread may also use a subject that differs from the one shown.

For these, Marcus reads the subject from the tokens his gateway receives, or from his cloud provider's logs. Before adding it to a rule, he confirms it begins with his organization's **Subject prefix**, shown in the connect dialogs:

```text
wimse://identity.anthropic.com/org/<your organization ID>/agent/
```

A subject found this way can belong to an agent that several channels share.